Ingrid publishes a Claude Code plugin for her research lab. To be generous about which versions of a helper plugin it accepts, she listed many alternatives, joined one after another with `||`. Claude Code now rejects the requirement with a message ending in `has version requirements too complex to intersect`.

This belongs to a pair of Claude Code plugin dependency errors:

```text
... has version requirements too complex to intersect
has an invalid version requirement
```

They mean that a dependency range isn't valid semver (semantic versioning), or that the combined ranges can't be intersected, so Claude Code can't work out which versions all of them allow. The remedy is in the ranges themselves: fix the invalid range, or simplify long `||` chains. Ingrid checks that each range is valid semver, then replaces her long list of alternatives with a shorter expression.